**Setup steps for `anthropics/agent-sdk-workshop`**

Setup for the Python Claude Agent SDK workshop is designed to reach first output in under 2 minutes. Clone the repository and run `pip install` for it. Next, copy the example environment file:

```bash
cp .env.example .env
```

Paste the API key into the new `.env` file, not into `.env.example`. The last step starts the demo and produces output:

```bash
./workshop demo
```